# Glossary: terms behind repository access refusals in the Claude Tag API

These terms apply to the Claude Tag API, a beta that only Claude Enterprise organizations can use. Every repository error below has status `400`.

**Bundle.** A resource that holds instructions, repositories, plugins, credentials and domain entries.

**Write access list.** The field `repositories`, spelled `Repositories` in the C# and Go SDKs.

**Read-only list.** The field `read_only_repositories`. Java and PHP call it `readOnlyRepositories`, while C# and Go call it `ReadOnlyRepositories`.

**Added entry.** An entry that a current read doesn't show in the same list. When an update carries just one of the two lists, the API refuses it if an added entry would alter access that the Bundle already grants.

**`repository_read_only`.** The update carried only `repositories`, and an added entry covers a repository that the Bundle holds as read-only:

```text
repositories: an entry would raise read-only access that the bundle grants; send `read_only_repositories` too; `details.repositories` lists each one
```

If write access is the goal, include both lists. If it isn't, remove the reported entries and the access stays read-only.

**`repository_writable`.** The opposite case: only `read_only_repositories` arrived, and an added entry names a repository that is writable in the Bundle:

```text
read_only_repositories: the bundle grants write access to what an entry names; send `repositories` too; `details.repositories` lists each one
```

Including both lists makes the repository read-only. Removing the reported entries leaves write access in place.

**`error.details.repositories`.** The response field that reports the offending entries for both codes above.

**`repository_renamed`.** An added entry uses the name that a repository had before a rename. Take the replacement from `error.details.current_names`, substitute it, and submit the list once more.